The bucket change for an Enterprise Frontier Safeguards (EFS) workspace on Claude Platform has to be confirmed before real traffic is sent. Until the change has taken effect, Sealed Safety Data might go to Anthropic-managed storage. A company offering EFS to its customers does this confirmation as part of verifying the workspace, after creating it with the company's bucket.